Faced with a question about a recent development, an AI model might admit that its training knowledge stops at a cutoff date, offer outdated information as though it were current, or decline to respond. You can see which happens by asking about a change you already know well, such as a revised standard, new leadership, an updated regulation, or a newly released tool. Asking again with web search turned on shows what retrieval changes. Claude Academy's AI Capabilities and Limitations course calls this check the staleness probe.